**Q: The Claude beta Messages API answered my continuation request with `resumption_token_unusable`. How do I get moving again, and does it matter that some of my traffic runs on Threads?**

The error, which has HTTP status 400, means that the request could not continue from `resumption.token`. The documented way forward is to start a new turn, and being on a Thread does change how.

For a request outside a Thread, remove both the token and the blocks that you appended. On a Thread, create a new Thread. In the error's `details`, the object `BetaResumptionTokenUnusableErrorDetails` carries `error_code: "resumption_token_unusable"`.